**Q: If I give a Claude agent several tools, doesn't it run through all of them on every request? I'd like a concrete picture of which ones get called.**

It doesn't run them all each time. In an agent built on the Claude API, Claude chooses tools according to the request. Suppose it has three datetime tools: `get_current_datetime` (current date and time), `add_duration_to_datetime` (adds time to a date) and `set_reminder` (creates a reminder for a specific time).

- "What's the time?" needs only `get_current_datetime`.
- "What day of the week is it in 11 days?" chains `get_current_datetime` followed by `add_duration_to_datetime`.
- A gym reminder for next Wednesday might use all three tools in sequence, including `set_reminder`.

You define none of these sequences yourself.